Two contractors are joining a game studio for a season, and the IT administrator, Dele, wonders whether letting them into the studio's Claude Enterprise account is his company's call or Anthropic's. He also wants to know who says what may be done with the things they type.

Both decisions belong to the studio. On Claude for Work, that is, a Team or Enterprise plan, the customer is the Controller of the data its Users submit, and that role carries two powers: the customer decides who can be a member of its team, and it gives Anthropic instructions on how submitted data can be used. Anthropic, as Processor, follows those instructions to provide the Claude service. Dele's studio can thus choose whether to admit the contractors, and the studio is the party that instructs Anthropic about their submissions.